**I'd like to know what the setup step in the Leadfeeder plugin looks at before I run it. What does it check?**

The setup step is the `a-getting-started` skill, shown as Getting Started, a one-time setup and readiness check for the Leadfeeder plugin for Claude. It confirms that the account is configured. It checks that ICPs exist, an ICP being a profile of your ideal customer. It also verifies that website visitors are actually being tracked. After those three checks, it runs a sample. The plugin's marketplace listing describes it as a 30-second check, and you start it by typing "Set up my Leadfeeder brief".